**Primary Owner removal warning in Claude for Government**

The Primary Owner role in Claude for Government got a removal warning in release 2026.11.19.1. The warning appears before someone's Primary Owner role is removed. It states that routing rules can then move that person to another organization, so the administrator learns of this possible consequence ahead of the removal and can take it into account.